# Questions and answers about the math-olympiad skill

**Where does it live?**
It is version 0.1.0 of a skill named math-olympiad, inside the plugin of the same name in Anthropic's GitHub repository anthropics/claude-plugins-official. The plugin's README gives this install command:

```
/plugin install math-olympiad@claude-plugins-official
```

**What does it do?**
It tackles IMO, Putnam, USAMO and AIME problems through pure reasoning without tools. Afterwards a verifier with a fresh context attacks the proof, checking specific failure patterns where a generic review would only say "check logic".

**What makes it activate?**
According to its description, requests like "verify this competition proof", "find a counterexample", "is this proof correct", "solve this IMO problem" or "prove this olympiad inequality" do so. So does any problem with "olympiad", "competition math", "USAMO", "Putnam" or "IMO" in it.

**Does it always give an answer?**
No. The skill describes its output as calibrated confidence and will say "no confident solution" in preference to bluffing. Its stated reason is that "wrong-and-confident is worse than honest abstain."

**What form does the output take?**
A clean PDF is produced on two conditions: verification has passed, and LaTeX is available.

**How are results kept straight when several problems run together?**
For a batch in one Workflow, the skill tells Claude to put the problem ID into `opts.label` on every `agent()` call, as in this example:

```
label: "P3:solver:2"
```

It explains that without labels, 36 results come back with no problem association. Problems run in parallel, so the label is what identifies a result, and the order of results is unimportant.